Walking through the organization-owned plugins of a Claude Enterprise organization in Python needs no hand-written paging code. With the Anthropic Python SDK, an ordinary `for` loop over the Plugins API list result requests further pages by itself whenever they are needed. The method that produces that result is `client.organization.plugins.list`, called here with the owner filter and a `limit` of 20:

```python
client = anthropic.Anthropic()

plugins = client.organization.plugins.list(owner_type="organization", limit=20)

# Further pages are fetched during iteration.
for plugin in plugins:
    print(plugin.name)
```